**Testing a Claude Code mod's timer without waiting**

Lena's Claude Code mod, plugin code whose hooks handle events, reminds her to stretch after 25 minutes. She cannot wait that long in a test, so she has been shortening the interval in the code and restoring it afterwards.

The `claude-code/testing` kit provides a mock clock, a clock that the test controls. `mock.clock(on)` answers every `$.clock` call the mod makes. Its time begins at `0` and changes only when the test moves it.

```typescript
import { mock, test } from 'claude-code/testing'

test('stretch reminder', async ($, on) => {
  const clock = mock.clock(on)
  await $.command.run({ command: 'stretch', args: '' })
  await clock.advance(1500000)
})
```

The `advance` call covers 25 minutes, and her checks follow it. For a different starting time, she passes milliseconds: `mock.clock(on, { now: 5000 })`.